**Q: What should happen if the entity clustering call errors out for one entity type? I'd rather not kill the whole run.**

Catch the error and skip merging for that type only. The Claude Cookbook knowledge graph guide, using the Anthropic Python SDK, wraps each per-type call in `try/except anthropic.APIError` and falls back to one cluster per name. Here `resolve()` is the function that asks `claude-sonnet-5-5` to cluster names, and `Cluster` is a Pydantic model with `canonical` and `aliases` fields:

```python
try:
    clusters = resolve(etype, entities_of_type)
except anthropic.APIError as e:
    clusters = [
        Cluster(canonical=n, aliases=[n]) for n in {x["name"] for x in entities_of_type}
    ]
for cluster in clusters:
    canonical_info[cluster.canonical] = {"type": etype, "aliases": cluster.aliases}
    for alias in cluster.aliases:
        alias_to_canonical[alias] = cluster.canonical
```

Either way you end up with two dicts: `alias_to_canonical` maps each alias to its canonical name, and `canonical_info` holds the type and aliases for each canonical name.